**Agent IDs of Claude Tag channels can change**

The agent ID, the `cagt_...` part of a full subject ending in `/agent/cagt_...`, isn't permanent for a Claude Tag channel. Deleting and recreating the Slack channel creates a new agent. The ID can also change when the channel is shared with another workspace in your Enterprise Grid or stops being shared. Any federated agent access rule pinned to the full subject can then stop matching: a gateway mapping, AWS trust policy condition, Google Cloud IAM binding, or VPC Service Controls rule. Update the rule whenever the ID changes.